Idle cleanup, which deletes the `/workspace` files of idle sessions in self-hosted Claude Managed Agents, does not restart its count when you re-enable it. The days that it spent turned off, for example after a rollback, count as idle time. As a result, every session that is already past the limit can lose its `/workspace` files within minutes of the limit being applied. Copy the files that you want to keep first, and only then put the limit back.